`/doctor prompt-audit`, the Claude Code command that checks instruction files for outdated or conflicting content (v2.1.283 or later), has a broad default scope. With no argument, it covers CLAUDE.md, CLAUDE.local.md and AGENTS.md files, plus the rules, skills, commands, subagents and output styles under `.claude/` and `~/.claude/`. Passing a path narrows it to that one file or directory:

```text
/doctor prompt-audit .claude/skills/deploy
```